**Worked example: a branded deck with Claude for PowerPoint**

Priya, a marketing lead, has built a custom brand guidelines skill, a package that teaches Claude her workflow. The skill includes her team's PowerPoint template, and she has enabled it in her Claude settings.

**Step 1: Open the add-in.** Skills enabled in Claude settings are also available in the Claude for Excel, PowerPoint, Word, and Outlook add-ins, so the skill is there when she opens Claude for PowerPoint. Because the skill was built with a specific template, Claude for PowerPoint can load that template exactly into her open presentation. Claude for Excel can do the same with an Excel template.

**Step 2: Ask.** She writes, "Draft slides on our spring campaign." Claude applies relevant skills automatically from a natural description, so no command is required. She could also type / in the sidebar to see the available skills and select one, as with /deck-check or /debug.

**Step 3: Fix a miss.** Suppose Claude does not use the skill. Priya checks that:

- the skill is toggled on in Customize > Skills
- its description field clearly explains when it should be used
- its instructions are clear and well-structured

She also tries a more explicit request: "Use my brand guidelines skill to create a presentation."

**Step 4: Move to another app.** Later she uses a research skill in Excel and receives detailed data breakdowns, although the same skill gave her a Word document in Cowork. This is expected, since Claude adapts a skill to the surface it is in, and some skills may work better on one surface than others. If she lets Claude work across apps, Claude can orchestrate another app to apply the skill.